**Why the version history does not grow after a rollback**

After switching a Claude Enterprise plugin to another version, you will find no new entry in its version list. The switch sends no files and adds no version; it only selects among versions already stored. It reaches members before the request finishes. The evidence is in the reply, a complete plugin object showing `served_version_id`, `served_version_pinned: true`, `latest_version_id`, `manifest_version`, `content_scan` and `components`. This is how the Plugins API's served-version change, `POST /v1/organizations/plugins/{plugin_id}`, behaves.